# Using an error status to refuse big files backfires

A hotel group's developer wants bulky uploads kept out of Claude, so the screening service answers large requests with HTTP `413`.

Inference hooks (Claude Enterprise only) don't read that as a refusal. When the AI security server rejects a file frame from file checks (beta), the result is a webhook failure, and `413` is a failure like any other. If **Failure handling** is set to **Allow the request**, that file proceeds uninspected. Outside shadow mode the failures also count toward the circuit breaker, and a trip stops prompt checks as well as file checks.

A real refusal means accepting the body and replying with HTTP 200:

```json
{ "action": "deny", "deny_reason": "This file is too large to upload." }
```

On a file frame, `deny_reason` might not reach the user. An Owner can also lower **Largest file size (MB)**.